**Q: I run security operations and I'm not a developer. What would my team actually get out of the Compliance API on the Claude Platform?**

Anthropic names three uses for security and compliance teams. The first is tracking user activity across the organization. The second is monitoring configuration changes, such as updates to account settings or changes to workspaces. The third is integrating Claude usage data into the compliance infrastructure the team already runs. The Compliance API, announced for the Claude Platform on March 30, 2026, delivers this through programmatic access to audit logs that admins can retrieve.